# Design note: logging the searches Claude runs with the tool search tool

A team operating an agent on the Claude API with `claude-opus-5-6` wants a record of which searches precede which tool calls. The agent uses the tool search tool, a server-side tool on Claude 4.5 and later models that discovers deferred tools (those marked `defer_loading: true`).

**Where the data is.** When Claude searches and then calls what it found, the assistant content holds three relevant blocks: `server_tool_use` for the search call, `tool_search_tool_result` for the results, and `tool_use` for the call to the discovered tool. The response ends with `stop_reason: "tool_use"`. The log reads the first block.

**Telling variants apart.** The regex variant is declared with type `tool_search_tool_regex_20251119` and name `tool_search_tool_regex`. The BM25 variant uses type `tool_search_tool_bm25_20251119` and name `tool_search_tool_bm25`. The search text sits under a different `input` key for each: `pattern` for regex and `query` for BM25.

```python
def summarize_search(block):
    # block: a server_tool_use block as a JSON-shaped dict
    search = block["input"]
    key = "pattern" if block["name"] == "tool_search_tool_regex" else "query"
    return {
        "id": block["id"],  # srvtoolu_...
        "text": search[key],
        "limit": search.get("limit", 5),
    }
```

**The `limit` column.** This input is optional, so the Python helper falls back to the default of 5. When present, it is an integer between 1 and 10,000 that caps the number of matching tools the search returns.

**Sizing the text column.** BM25 searches are natural language queries with a ceiling of 500 characters. Regex patterns are capped lower, at 200 characters, so a 500-character column fits either variant.